Suppose a developer needs the exact name of a memory-related class in the Claude API C# SDK. A case-insensitive text search over the SDK's DLL locates class and property names quickly, and nothing heavier is required. Escalating to reflection, that is, dumping members from a program started by `dotnet run`, tends to backfire: many environments background the slow first compile, and a polling loop follows. The search itself is `strings` on `Anthropic.dll`, filtered through `grep -i`:

```bash
strings ~/.nuget/packages/anthropic/*/lib/*/Anthropic.dll | grep -i memory
```